**Two tickets that looked like duplicates**

A project manager at a translation-memory startup merges two tickets because both mention `claude-fable-5`. One asks what sort of name that string is and how it relates to versions. The other asks how long the model will remain usable. The engineer who picks up the merged ticket splits it again, since Claude Platform answers the questions in different places.

The naming ticket goes to "Model IDs and versioning", https://platform.claude.com/docs/en/about-claude/models/model-ids-and-versions, which explains how model IDs, aliases and pinned snapshots work.

The longevity ticket goes to "Model deprecations", https://platform.claude.com/docs/en/about-claude/model-deprecations, which gives lifecycle status and retirement commitments for every Claude model. For Claude Fable 5, those are a status of Active (legacy) and retirement not sooner than June 9, 2027. She attaches one link to each ticket and assigns them separately.